**What kinds of browser state changes does Claude's beta Messages API define? I want to handle every variant in my switch statement.**

There are four variants of `BetaBrowserStateChange` in the Claude platform's beta Messages API. One concerns tabs: `BetaBrowserStateChangeTabOpened`. The other three concern downloads: `BetaBrowserStateChangeDownloadStarted`, `BetaBrowserStateChangeDownloadCompleted` and `BetaBrowserStateChangeDownloadFailed`. A switch statement with a branch for each of those four types covers the whole union, which means one case for an opened tab and separate cases for a download that has started, one that has completed and one that has failed.